The QuickDesign CLI (@quickdesign/cli) generates both AI images and AI videos from a terminal. Its README lists Nano Banana and GPT Image for images, and Sora 2, Kling and Seedance 2.0 for video, including reference-to-video and UGC. One command starts the generation job, polls it and saves the result to disk, as in this image example:

```bash
quickdesign image generate \
  --prompt "studio photo of a silver bracelet on white background" \
  --model nano-banana-2 --wait -o ./bracelet.jpg
```